**Copying an entry from one list to the other changes its meaning**

A developer who writes `example.com` on `web_fetch` has covered the domain and all its subdomains. Pasting that string into a Claude Managed Agents (beta) environment's host list covers less: `www.example.com` does not match. Switching to `*.example.com` there picks up every subdomain but drops `example.com` itself. The broad behavior belongs to the tool's `allowed_domains`, and the narrow behavior belongs to the environment's `allowed_hosts`.